**Strict or lenient validation chosen per project**

A single Claude Code hook script can apply strict validation in one project and lenient validation in another by reading a settings file from the project. The sample file, `.claude-hooks-config.json`, has three keys:

```json
{
  "strict_mode": true,
  "allowed_commands": ["ls", "pwd", "grep"],
  "forbidden_paths": ["/etc", "/sys"]
}
```

The script begins with `cd "$CLAUDE_PROJECT_DIR" || exit 1`, checks that the file is present, and fetches the setting with `jq -r '.strict_mode' .claude-hooks-config.json`. The plugin-dev toolkit's "Advanced Hook Use Cases" reference presents this under the name dynamic hook configuration.